A market-research tool generates very long written analyses with Claude and saves each one to a file. The developer switched to streaming because of the length, and is now writing code to stitch the pieces back together, although nobody watches the text arrive.

That code is unnecessary. When events don't need to be processed incrementally, the Anthropic SDK can consume the stream and return the complete `Message` object. In Python, the method is `get_final_message()`:

```python
client = anthropic.Anthropic()

with client.messages.stream(
    max_tokens=128000,
    messages=[{"role": "user", "content": "Write a detailed analysis..."}],
    model="claude-sonnet-5",
) as stream:
    message = stream.get_final_message()

print(next(block.text for block in message.content if block.type == "text"))
```

The result is identical to what a non-streaming call returns, so code that reads `message.content` works as before. The request still uses the streaming Messages API, one of the options suited to a large `max_tokens` value.